**Q: I see two "minted" events for our Claude Code self-hosted runner pool. Are they the same key logged twice? Could either one add a runner?**

They are two different keys, and only one lets a runner join. In the Claude Compliance API (`GET /v1/compliance/activities`), `claude_code_runner_pool_secret_minted` records the minting of a registration key, which runners present in order to join the pool. `claude_code_runner_pool_proxy_key_minted` records an administrator minting an agent proxy key for the pool. A customer-run agent proxy trades that key for short-lived proxy tokens, and the key cannot register runners. In both activities the key itself is never recorded, so you can't recover its value from the feed.